**Counting weekends in the reply window**

A small team behind a wedding-planning assistant noticed on Thursday that Anthropic had flagged some messages on Monday. Their reminder bot counted seven working days from Thursday, which lands well past the real deadline.

A Safety Case, the case Anthropic sends with flagged messages to investigate, gives an organization 7 calendar days to respond. The clock runs from the case's `created_at`, not from the day someone opens it, and weekends count. A case created on Monday, November 23, 2026 needs its answer by Monday, November 30.

With the Safety Cases API (beta, part of the Compliance API), the team sends one response request that tells Anthropic what the investigation found. That request closes the Safety Case and the response can't be changed later, so the team finishes investigating before sending it. The bot now adds seven days to `created_at`.